Between jobs, an electrician in Australia asks Claude how his cash looks over the next three months and wants to know what the reply will contain.

The cash-flow-snapshot skill in Anthropic's small-business plugin fixes the shape of its chat summary. A title line reads "Cash Flow Snapshot — <date range>". Next come the sources used, then the opening balance with its as-of date, or "none on file — net change only" when no balance is known. The forecast follows as a table with rows for 30-day, 60-day and 90-day net and columns for Expected, Low and High. Risks close the summary as a short bulleted list under "⚠ Risks flagged: <count>". Every amount carries the business's currency code, as in AUD X,XXX, and never a bare symbol.